Screenwriters at a small studio draft scenes together on Zoom calls, and their developer is building an in-meeting editor. Several people will type in the same passage at once, so their edits have to merge without clashing.

For collaborative editing such as text and whiteboards, the Collaborate mode guide in the Zoom plugin for Claude (Anthropic's knowledge-work-plugins repository) recommends the CRDT pattern with Y.js, because it gives conflict-free resolution. The pattern uses the `yjs` and `y-webrtc` packages. It creates a `Y.Doc` and a `WebrtcProvider`, with the meeting UUID as the room name and a `signaling` server URL:

```javascript
import * as Y from 'yjs';
import { WebrtcProvider } from 'y-webrtc';

const meetingUUID = await zoomSdk.getMeetingUUID();

const ydoc = new Y.Doc();
const provider = new WebrtcProvider(meetingUUID.meetingUUID, ydoc, {
  signaling: ['wss://your-signaling-server.com']
});
```

For production, the guide says to host your own signaling server.